**If I restore the old tool list, is all the thinking valid again?**

*I just changed `tools` for live Claude Opus 5.5 conversations and the Claude API began returning "bound to a different conversation". Reverting should put everything back to normal, I think.*

Partly. Undoing a recent change is a legitimate fix: put back what your code changed, and the thinking blocks Claude produced before the change become valid again. The catch is any thinking produced since the change. Once you revert, those blocks are the ones that fail.

Handle them in one of two ways. Remove that newer thinking from the history, or keep sending `thinking.block_binding.prefix_mismatch_behavior` as `"drop_block"`, with the beta header `anthropic-beta: thinking-binding-controls-2026-08-01`, on each later request so the API drops the invalid blocks.